Allow or deny: those are the two verdicts your HTTPS service can give after Anthropic sends it a signed `POST` with a conversation transcript inside. One such call is made for each governed request. You write and host the service, and Anthropic initiates the connection to it. The service goes by the name AI security server, and it is what an Inference hooks integration consists of. Organizations outside Claude Enterprise can't use Inference hooks.